Approving every paid test one by one would be tedious for the developer of a family-history storytelling tool, yet he wants a firm ceiling on what speed experiments against the Claude API may cost.

Naming a budget solves both problems in `/claude-api latency-optimize`. The amount he names approves every billed run that fits inside it and nothing past it. Without a yes of some kind, no billed run happens at all.

Approval does not spread to related workflows. Suppose the session suggests moving to a sibling guide such as `cost-optimize`, the one concerned with spend, and he agrees. That yes merely starts the sibling guide. Its sign-offs and its billed runs each keep requiring their own approval, so he will be asked again before it spends anything.